**Test-case count versus grading quality**

A team designing evaluations for Claude may have to choose between a small set of cases scored carefully by people and a big set scored by an automated method. A reference answer in Anthropic's July 2, 2024 Claude Cookbook guide "Retrieval augmented generation" came down on the side of quantity. More test cases with automated grading were preferred, even though the smaller alternative offered high-quality human grading.